# Service-account credentials in Claude Desktop on 3P with Google Cloud's Agent Platform

Claude Desktop on 3P can reach Claude models on Google Cloud's Agent Platform (formerly Vertex AI) with a service-account key. The configuration key for this is `inferenceVertexCredentialsFile`, a string available since version 1.2581.0. Its value is the full path to a service-account JSON file. Left unset, it means Application Default Credentials (ADC), the credentials that Google's client library looks up on its own.

**The fallback.** The ADC search applies when no other credential source is configured: no `inferenceVertexCredentialsFile`, no OAuth client keys, no Workforce Identity keys and no `inferenceCredentialHelper`. The Google client library then follows the standard ADC path on the device. It checks `~/.config/gcloud/application_default_credentials.json` first and the environment's metadata server second.

**Consent.** The key is marked consent-required, and the rule depends on how the value arrives. An MDM profile, the local configuration file and the Enterprise Admin Console can all set it without approval. A value delivered by a bootstrap server takes effect only after the user approves it, unless machine-scoped device management set that server's address. The `trustBootstrapDelivery` key overrides this default.

**Remote Code sessions.** A Code session over SSH to a Linux or macOS host looks for the file at the same place under the user's home folder on that host. When the file on the local computer sits outside the home folder, these sessions need a launcher. With the key unset, they use the file that `gcloud auth application-default login` leaves on the host.